**The customer's access token: one header you can drop, two settings you can't send**

The customer's access token in Claude Platform linked billing (beta) is the OAuth credential that lets a Claude API request bill that customer's Claude organization. With it, the `anthropic-user-profile-id` header is optional. The token does impose two limits: the request can't name any other user profile, and it can't set `bill_to: "self"`. Breaking either one returns `400 invalid_request_error` with no error code. Name only that customer's profile, and use your app's operator service account for requests that you pay for.